**Q: My team sync should repeat on Mondays and Wednesdays. Monday is day 1 in the Zoom API, so I'd send `weekly_days: '1,3'`, correct?**

A: That would be off by a day. In `recurrence.weekly_days`, the numbering starts with 1 for Sunday, then 2 for Monday, and so on. Monday and Wednesday are therefore `'2,4'`. The value is a string of day numbers separated by commas, as you wrote it. The Meeting Automation guide in the Zoom plugin, a partner-built Claude plugin in Anthropic's knowledge-work-plugins repository, uses that same schedule in its weekly example, posted to `https://api.zoom.us/v2/users/me/meetings` with a top-level `type: 8`:

```javascript
recurrence: {
  type: 2,  // Weekly
  repeat_interval: 1,
  weekly_days: '2,4',  // Monday, Wednesday (1=Sun, 2=Mon, etc.)
  end_date_time: '2024-12-31T00:00:00Z'
}
```